The hostname in a request shows which AWS route to Claude is in use. Calls to `bedrock-runtime.{region}.amazonaws.com` use Converse or InvokeModel and belong to Amazon Bedrock's `bedrock-runtime`. Calls to `/anthropic/v1/messages` on `bedrock-mantle.{region}.api.aws` reach the Messages API through Amazon Bedrock's `bedrock-mantle`. When the host is `aws-external-anthropic.{region}.api.aws` and the path follows the Claude API pattern `/v1/{endpoint}`, the product is Claude Platform on AWS.